Long maintenance manuals for farm equipment often pause before they finish. In one run, claude-opus-5-5 refused, the backup model carried on, and then the turn paused. The developer is tempted to put the backup's name in `model` for the next request.

That edit is wrong when server-side fallback is used with Resumable Messages (Claude API beta, header `resumption-2026-10-08`). To resume a paused turn, `model` and `fallbacks` both stay the same. The model that paused continues the turn, even if it is the fallback model.

The resuming request has a limit, too: it doesn't fall back. If it is refused, the app starts the turn again. One exception exists. When the turn paused at `pause_turn`, a retry on another model might be possible, and `stop_details.resumption` says whether it is.